**Registered the audience app in Entra. Where does its ID get used?**

*I have the GUID saved from `az ad app create` and an AKS pod with Entra Workload Identity that needs to call Claude. What now?*

That GUID is `<APP_ID>`, the client ID of the app registration representing the Claude API audience, and it goes in two places.

1. In the pod's request to Microsoft Entra ID, as the scope `api://<APP_ID>/.default`. This asks for a token addressed to that audience.
2. In the Anthropic federation rule (the record that decides which tokens may be exchanged), as `match.audience`. For v2.0 tokens the value is the GUID itself: `"audience": "<APP_ID>"`.

For the second, fetch an Entra token from the pod, decode it, and copy its `aud` claim. The rule's `audience` must equal that value exactly.